The data model behind an elevator service company's workspace dashboard cascades: drop a claude.ai project row, and its chat rows and session rows vanish too. The developer wants the dashboard to mirror what really happens upstream.

A cascade doesn't mirror it. Projects are removed with the Compliance API's Delete project endpoint, which takes a Claude Enterprise Compliance Access Key with `delete:compliance_user_data`. In the new projects experience, the call deletes a project together with its remote sessions, but some of those remote sessions can remain. Some chats can remain too. For example, a chat of an upgraded classic project stays even when its session in the cloud is deleted, though it can stop taking new messages.

The dashboard should keep chat and session rows independent of the project row. A leftover chat that is no longer wanted is removed with `DELETE /v1/compliance/apps/chats/{claude_chat_id}`.